Before launching a real-estate listing writer, its solo developer budgets a day for code that glues streamed tool arguments back together. All the app needs is the finished listing once the call ends.

That work may be unnecessary. Streamed tool input on the Claude Messages API arrives as `partial_json` string fragments, and where an Anthropic SDK provides an accumulator helper, the helper assembles them automatically. In the Python SDK, with `request` holding the model, tools and messages, the assembled input is read from the final message:

```python
with client.messages.stream(**request) as stream:
    final_message = stream.get_final_message()

for block in final_message.content:
    if block.type == "tool_use":
        print(block.input)
```

Manual accumulation suits two cases: the SDK has no helper, or the developer wants full control over how the input is assembled. It means appending each fragment to a string and parsing it, with a guard, at `content_block_stop`.